**My laptop slept mid-run and the stream died. The Claude Managed Agents session still exists. Is opening a fresh stream enough?**

Not by itself, since a new stream delivers only events emitted after it opens. To resume without gaps on Claude Managed Agents (beta), pair the stream with the event history:

1. Open the new stream first, so that it buffers incoming events.
2. List the session's full event history and record every event ID as seen.
3. Read the live stream, and skip each event that the history already returned.

The ID check keeps events that appear in both places from being handled twice. One more duty applies if the session uses async tools: look through the history for calls that still wait for your answer, and answer them.